**Supplying environment variables to a managed stdio MCP server in Claude Desktop**

A managed stdio MCP (Model Context Protocol) server in Claude Desktop can get its environment variables from a helper program that prints them as JSON. The program's result is cached, and by default a cached result can be at most 300 seconds old. Version v1.21459.0, released on 2026-07-14, brought the two settings involved. On an entry in `managedMcpServers`, the executable is named in the string subfield `envHelper`, and the maximum cache age in seconds goes in the integer subfield `envHelperTtlSec`.